`anthropic_beta_claude_tag_bundles` is a data source in the Anthropic Terraform provider, which is in public beta and installs from the official source address `anthropics/anthropic`. It reads Claude Tag Bundles and exposes them through `items`, a read-only attribute of type Attributes List in which each entry describes one Bundle. Because the provider is beta pre-release software, later development may bring breaking changes that require configuration updates.

```hcl
data "anthropic_beta_claude_tag_bundles" "example" {}
```